Five minutes is the time to live (TTL) behind every cache read and cache write price in the Claude Platform's model lineup. For example, the $5 per million tokens listed for a cache write on Claude Opus 5.5 is a 5-minute figure. Beyond this form of prompt caching, Anthropic makes available an option that it calls extended prompt caching.